Marit runs the office of a small veterinary practice. Appointment history sits in a Postgres database, and an older booking tool left behind a SQLite file on her Mac. She uses Claude most days and wants to know whether anything in the Claude marketplace is built for working with these two kinds of database.

The Supersql plugin fits her case. Its listing, at claude.com/marketplace/plugins/supersql, describes Supersql as a "SQL client and database client for Postgres and SQLite files on your Mac," meaning a tool for writing queries and working with databases. Marit installs it from that page with the Add to Claude button. Besides a set of skills, the plugin includes a Supersql connector, which connects to mcp.supersql.app. To let Claude work on her own databases, she also needs the Supersql app on her Mac, because Claude cannot reach them without it.